A freelance developer, Tomás, is asked by a small design studio to write a tool that sorts staff into permission groups through the Claude API. He has already built something similar for a larger client and plans to reuse the code that calls `POST /v1/organizations/rbac_groups/{rbac_group_id}/members`.

Before quoting the job, he should ask what kind of organization the studio has. That call is the Add RBAC Group Member endpoint, part of the RBAC Groups API, and the RBAC Groups API is available to Claude Enterprise organizations only. If the studio is a Claude Enterprise organization, the code can add Users to its RBAC Groups, except groups provisioned by an identity provider (source type `"scim"`). If it is not, this API is unavailable to the studio and the reused code does not apply.